**Q: A colleague says Zoom meeting UUIDs with slashes need URL-encoding twice before going into the recordings endpoint. That looks like a bug to me, but is he right?**

He is right, according to the partner-built Zoom plugin in Anthropic's knowledge-work-plugins repository. Its Recording & Transcription guide notes that a meeting UUID must be double-encoded in the recordings API path if it contains `/` or `//`. The example nests two calls to `encodeURIComponent` and puts the result in the URL:

```javascript
// Double-encode UUID if it contains '/' or '//'
const encodedUuid = encodeURIComponent(encodeURIComponent(meetingUuid));

const response = await axios.get(
  `https://api.zoom.us/v2/meetings/${encodedUuid}/recordings`,
  {
    headers: { 'Authorization': `Bearer ${accessToken}` }
  }
);
```

The guide uses this request to look up a meeting's `recording_files` and find its transcript.